"Enterprise desktop collaboration app" is the first of three macOS Meeting SDK scenarios in the Zoom plugin, a partner-built Claude plugin in the anthropics/knowledge-work-plugins GitHub repository. This design embeds the default UI so that the app can be rolled out quickly. It adds policy-based host controls, and it logs meeting lifecycle and quality stats so that they are available for support analytics.